**Can I pull what's on the claude.ai Security posture page programmatically, and see when attestations change?**

Yes, through the Compliance API, which has included Security posture data since November 5, 2026. The feature is in beta and is for Claude Enterprise organizations.

To read an organization's current Security posture results, call this endpoint:

```
GET /v1/compliance/organizations/{organization_id}/security_posture
```

For changes, use the Compliance API's Activity Feed. It records changes to attestations on the **Security posture** page, found in claude.ai under **Organization settings**. The endpoint tells you where the results stand now, and the Activity Feed gives you the record of attestation changes.